**Setup tokens** is the area of a Claude Enterprise MCP tunnel's page in claude.ai where an Owner (Owner or Primary Owner) revokes setup tokens. After a wrong tunnel domain or ID is corrected, the Owner revokes there each setup token that was obtained for the correct tunnel, passing over any that is already revoked. This first cleanup step is always done. The page opens from **Organization settings > Tunnels**. On a research preview tunnel, these instructions hold only for release 3.0.0 or later.